**A word cut in half, then completed**

A pause can split a word: a Claude stream may stop after "An ind", partway through "index". Continuing the turn doesn't begin at the missing letters. The new stream opens the text block with an empty string in `content_block_start`, delivers "An ind" a second time, and only then sends "ex speeds up". The repeated delta has `"replayed": true` and the new one has `"replayed": false`. Resending the unfinished block from its beginning is how a resuming request streams in Resumable Messages, a Claude API beta.